**How far does the check for `ant__` custom tools extend?**

Clearing `ant__`-prefixed custom tools from a session's own agent may not be enough to end the 400 error on new Claude Managed Agents (beta) sessions. These application-run tools also block creation when another listed agent carries one. Inspect every agent in the `predefined_agents` list of `subagents`, then every agent in the `predefined_agents` list of `workflows`. In C# and Go the fields are `PredefinedAgents`, `Subagents` and `Workflows`, and in Java and PHP the list is `predefinedAgents`. Sessions that already exist aren't affected.